Automations.app's meta-ads-creative-placement-qa skill handles planning and QA (quality assurance) of Meta creative variants for feeds, Stories and Reels. It works without assuming that one crop or format works everywhere. The skill is part of Meta Ads Skills - Automations.app, a Claude marketplace plugin with twelve AI agent skills for cross-platform Meta advertising.